The CWE Terms of Use, as reproduced in the third-party notices of the Claude Security plugin for Claude Code, cover MITRE's Common Weakness Enumeration (CWE). They say CWE "is free to use by any organization or individual for any research, development, and/or commercial purposes". Under them, The MITRE Corporation grants a non-exclusive, royalty-free license to use CWE for those purposes. One condition applies: any copy made for such purposes is authorized only if it reproduces MITRE's copyright designation and the license.